Getting ready for the daily standup, recapping the previous day's commits, pull requests and ticket moves, sorting work under yesterday, today and blockers, or turning a handful of rough notes into an update that can be shared: these are the four uses named in the description of one skill from Anthropic's knowledge-work-plugins GitHub repository. That skill is `standup`, in the Engineering plugin, and the argument hint it declares is `[yesterday | today | blockers]`.